**Troubleshooting: an ultrareview ended without findings**

This entry covers ultrareview, the research preview cloud code review that Claude Code starts with `/code-review ultra`.

**You stopped the review from `/tasks`.** The `/tasks` command shows running and completed reviews, opens their detail views, and can stop one in progress. After a stop, Claude Code archives the cloud session and doesn't hand back partial findings.

**Claude says the review was stopped.** The review's cloud session was stopped or archived on claude.ai before the review finished.

**Claude says the session wasn't found.** There are two possible causes. Either the cloud session was deleted, or you signed in to a different Claude account or organization after launching the review.

**You switched accounts mid-review.** The work isn't necessarily lost, because the review may still finish under the account that started it. If it is still running, sign back in as that account and resume the conversation to re-attach it:

```bash
claude --resume
```

**A free run is gone although nothing came back.** That is expected. A run counts as soon as its cloud session starts. On Pro, Max and Ultra, which include 3 one-time free runs, a review that you stop early or that fails to complete uses up one of them. A paid review in the same situation bills only for the portion that ran.

Before launching a replacement, open `/tasks` to see whether the original review is still in progress.